**`~/.claude/skills/`: global install of `create-mcp-app` in Claude Code**

The `~/.claude/skills/` directory on macOS and Linux, or `%USERPROFILE%\.claude\skills\` on Windows, is where Claude Code skills are installed globally, which makes them available in all projects. To put the `create-mcp-app` skill there, so that Claude Code can scaffold MCP Apps (interactive UI applications for the Model Context Protocol), clone the ext-apps repository and copy the skill folder.

macOS/Linux:

```bash
cp -r ext-apps/plugins/mcp-apps/skills/create-mcp-app ~/.claude/skills/create-mcp-app
```

Windows PowerShell:

```powershell
Copy-Item -Recurse ext-apps\plugins\mcp-apps\skills\create-mcp-app $env:USERPROFILE\.claude\skills\create-mcp-app
```